**Questions and Answers: Access, Limits and Tools in 8am MyCase**

*What is 8am MyCase?*
It is a plugin that connects Claude to MyCase, the legal practice management software from 8am.

*Whose account does Claude use?*
Claude acts through the account of the person making the request. Users sign in with their own MyCase account, and each request runs as that user under their existing MyCase permissions. What Claude can see and change is limited to what that MyCase user can see and change.

*Can Claude delete a record or handle a payment?*
No. Deleting records is not possible through Claude, and neither is recording or moving payments. Those actions have to be done in MyCase itself.

*Which tools connect people and companies to records?*
For clients, the listed tools include `add_clients_to_case` and `add_clients_to_company`. For companies there is `add_companies_to_case`. Staff are covered by `add_staff_to_case`, `add_staff_to_event` and `add_staff_to_task`. The plugin also offers `convert_lead`.

*Which creation tools exist apart from the case-specific ones?*
Clients and companies have `create_client`, `create_client_note`, `create_company` and `create_company_note`. Custom fields have `create_custom_field` and `create_custom_field_options`. Documents have `create_document` and `create_document_version`. The listing also names `create_call`, `create_event` and `create_expense`.

*Is there any condition on adding or updating records?*
Yes. The listing describes adding and updating records as available on the Advanced MyCase plan, and any change still has to be one that the signed-in MyCase user is permitted to make.